`litigation-legal`, the Litigation Counsel Plugin in Anthropic's claude-for-legal repository, uses separate folders because each one has a distinct workflow. Matters are tracked in the portfolio. Demand letters and inbound items may or may not rise to a matter. Outside-counsel status drafts are periodic artifacts. When items relate to one another, the `related_matters` field and cross-links in `matter.md`, the file for an individual matter, tie them together.